**I've written tools for the Anthropic Go SDK and now want to run them for a self-hosted managed-agents session while logging every call. Which helper fits?**

Use the session tool runner. It works with the same `anthropic.BetaTool` shape as the Messages tool runner, and you create it with this call:

```go
client.Beta.Sessions.Events.NewToolRunner(ctx, sessionID, anthropic.SessionToolRunnerOptions{...})
```

For each call the session is waiting on, it runs the matching tool, posts the result, and yields the dispatched call, so using it directly lets you observe each one. Add `defer runner.Close()` after creating it.

This runner sends no heartbeats for the work item. That job belongs to the worker created by `environments.NewEnvironmentWorker`, which keeps the work item alive until the session is done.